For the parts of a science lesson where the class works as one group, the teacher gets facilitation moves, key questions and a warning about what to avoid. Two further elements depend on a condition: a consensus model update move and a Driving Question Board (DQB) reference are included for lessons confirmed as OpenSciEd. This is the content that Anthropic's `k12-lesson-differentiation` skill prescribes for each whole-class phase of its integrated teacher plan.